`AnthropicFoundry`, the Foundry client in Anthropic's Python SDK, can authenticate to Claude in Microsoft Foundry with Microsoft Entra ID in place of an API key. Pass a token provider to `azure_ad_token_provider`, built from `azure.identity`. Entra ID authentication must already be enabled on the resource. Replace `example-resource` with your resource name.

```python
from anthropic import AnthropicFoundry
from azure.identity import DefaultAzureCredential, get_bearer_token_provider

client = AnthropicFoundry(
    resource="example-resource",
    azure_ad_token_provider=get_bearer_token_provider(
        DefaultAzureCredential(), "https://ai.azure.com/.default"
    ),
)

message = client.messages.create(
    model="claude-opus-5-6",
    max_tokens=1024,
    messages=[{"role": "user", "content": "Hello!"}],
)
```